# Troubleshooting: A Hook Field or Event Is Missing in the TypeScript Agent SDK

Hooks are callbacks that the TypeScript Agent SDK runs at named events. Some of their inputs depend on the installed version, so check that first when data is absent.

## `mcp_server` is undefined in a `PermissionDenied` hook

`PermissionDeniedHookInput` always carries `tool_name`, `tool_input`, `tool_use_id` and the `reason` string. The `mcp_server` field, of type `McpServerProvenance`, is optional, and there are two causes to rule out:

- The SDK is older than Agent SDK v0.3.274, the first release that supports the field.
- The tool does not come from an MCP server. The field is present for tools that do.

## `attachments` is undefined in a `UserPromptSubmit` hook

The `attachments` array on `UserPromptSubmitHookInput` requires Claude Code v2.1.348 or later. The SDK bundles a Claude Code binary and its version tracks that binary: SDK v0.3.191 bundles Claude Code v2.1.191, for example. Install an SDK release whose patch number is 348 or higher.

On a supported version the array remains optional, as does `session_title`, while `prompt` is required. Each attachment has a `type` of `"image"` or `"document"`. Its `media_type` and `file_path` are both optional, so an attachment without a path still fits the type.

## `Interrupt` data is not available

The `Interrupt` hook input requires Agent SDK v0.3.335 or later. After upgrading, expect a `source` of `"user"`, `"session"` or `"system"` and a `reason` of `"stop"`, `"permission_denied"`, `"rewind"` or `"other"`. An undefined `via` is valid because the field is optional. When it is set, it equals `"terminal"` or `"client"`.